`auto_raise` on a List Effective Spend Limits row describes an automatic raise of the limit identified by `spend_limit_id`. It is `null` unless two conditions hold: `source` is the member's own per-user limit (type `user`), and that limit has an automatic raise. Inside it, `spend_limit_increase_request_id` is the tagged ID (`slir_...`) of the spend-limit increase request whose automatic approval set the limit. The endpoint is a beta Claude API endpoint for Claude Enterprise organizations only.